Dash0's plugin for Claude Code offers a choice of destination for its telemetry, meaning the OpenTelemetry trace data that it captures from Claude Code sessions. It can send that telemetry to Dash0, or to any OpenTelemetry-compatible backend. The plugin therefore does not require Dash0 itself to be the receiving system.